# How to move a repository between write and read-only access in a Claude Tag Bundle

A Claude Tag Bundle keeps two lists of GitHub repositories for Claude: `repositories` for write access and `read_only_repositories` for read-only access. The Claude API's beta endpoint Update Bundle Repositories replaces those lists, and moving a repository from one to the other takes a single request that carries both.

Suppose the Bundle has write access to `acme/api` and `acme-labs/*` and read-only access to `acme/docs`, and `acme/api` should become read-only.

1. Write out the full new write list without the repository: `["acme-labs/*"]`.
2. Write out the full new read-only list with it added: `["acme/docs", "acme/api"]`. An added read-only entry must have the form `owner/repo`. Order and letter case do not matter in either list.
3. Send both lists together.

```bash
curl https://api.anthropic.com/v1/organizations/claude_tag/bundles/$BUNDLE_ID/repositories \
    -H 'Content-Type: application/json' \
    -H 'anthropic-version: 2026-10-21' \
    -H 'anthropic-beta: experimental-claude-tag-2026-10-21' \
    -H "Authorization: Bearer $ANTHROPIC_API_KEY" \
    -d '{
          "read_only_repositories": ["acme/docs", "acme/api"],
          "repositories": ["acme-labs/*"]
        }'
```

## What happens with only one list

Both parameters are optional, but a move sent with just one of them fails with HTTP 400.

- Adding `acme/api` to `read_only_repositories` while leaving `repositories` out returns `repository_writable`, because the added entry names a repository that the Bundle grants write access to.
- The reverse case is adding `acme/docs` to `repositories` while leaving `read_only_repositories` out. That returns `repository_read_only`, because the added entry would raise read-only access that the Bundle grants.

To promote `acme/docs` to write access from the starting state, send a body that has it in `repositories`, next to `acme/api` and `acme-labs/*`, and a `read_only_repositories` list that no longer contains it.